**Is `xhigh` the top effort setting for Claude? The name sounds like the ceiling.**

One level sits above it. Effort controls how many tokens Claude spends on a response, and its levels run from lowest to highest as `low`, `medium`, `high`, `xhigh`, `max`. So `xhigh` is fourth and `max` is the highest.

Support for those upper two is not universal: some Claude models lack `max` or `xhigh`. When you loop over levels to compare them on the Claude Messages API, remove whichever levels your model doesn't have. For a model that has neither of the two, the Python loop header shrinks to this:

```python
for effort in ("low", "medium", "high"):
```